# Questions a new admin asks about Claude Tag Bundle credentials

**What do Bundle credentials give us?**
They let Claude work with outside services from Slack. A Claude Tag Bundle can store a credential for something like your billing API. Through the Claude Tag API, your own systems can put those credentials in place and rotate their secrets.

**Can any organization use the API?**
No. The Claude Tag API is open to Claude Enterprise organizations only. It is in beta, and its beta header is `experimental-claude-tag-2026-10-21`.

**Which jobs are credentials meant for?**
There are four:

- Letting Claude call a service that accepts an API key, a password or a private key.
- Rotating secrets from a pipeline or a secrets manager.
- Auditing which credentials a Bundle holds.
- Making Claude stop using a credential.

**Our CRM uses an OAuth sign-in. Is that a credential too?**
It isn't. When a service uses another method, such as an OAuth sign-in or a client secret, add a connector to the Bundle in claude.ai.

**What about a public endpoint, or our GitHub code?**
A service that needs no credential only needs its host allowed. For GitHub, add repositories to the Bundle.

**Will Claude see our API key?**
Claude Tag doesn't hand the secret to Claude, and no Claude Tag API response contains it. One path remains open: Claude reads whatever the outside service sends back. If the service repeats the secret in a response, Claude sees it there.